**Data retention and data sharing messages in Claude Code**

`In order to access this model, your organization or workspace must have data retention enabled` is a Claude Code message showing that a data retention setting blocks the model. It is resolved by switching to a model available under ZDR (zero data retention). Two similar messages belong to specific platforms. `data retention mode ... is not available for this model` concerns data retention on Amazon Bedrock. `Access to this model requires data sharing to be enabled` concerns data sharing on Agent Platform.